For developers who want a 5.2 model on the Claude API without seeking access approval, or on Microsoft Foundry, Claude Platform on AWS, Amazon Bedrock (`bedrock-runtime`), or Claude Models on Google Cloud in its Anthropic managed or Google managed form, the model is Claude Fable 5.2. A second model with the same capabilities is reserved for organizations verified by an Anthropic program, the Cyber Verification Program being one example. Getting it starts with an application to the program matching the use case, or with the Anthropic account team. That model is Claude Mythos 5.2.